A completion promise, in the Ralph Loop plugin for Claude Code, is how Claude signals that a looped task is finished. Claude must output a `<promise>` tag, for example:

```
<promise>TASK COMPLETE</promise>
```

The plugin's stop hook, which intercepts Claude's attempts to exit, looks for this specific tag. A Ralph loop that has neither the tag nor a `--max-iterations` limit runs infinitely.